**Single-call extraction in "Knowledge graph construction with Claude"**

The Claude Cookbook guide "Knowledge graph construction with Claude" merges two classical stages into one Claude call per document. Classical NER (named-entity recognition) tags spans of text with labels such as PERSON, ORG and LOC. Classical relation extraction then sorts pairs of those spans into relation types. Each traditionally needs labeled training data for every domain. The guide does both at once with structured outputs, which make the response follow a defined schema, using `claude-haiku-5-5` as the extraction model.